Yusuf leaves a Claude Code cloud session idle overnight while it waits for his review. In the morning he wants Claude to look up open bugs through a tool that one of his plugins supplies. His habit is to send a throwaway message first and wait a while, assuming that the tool can't be used until something warms it up.

The ritual is unnecessary. The tool belongs to an MCP (Model Context Protocol) server bundled with the plugin. In Claude Code cloud sessions, an MCP call to a plugin server that isn't connected yet starts that server on demand and waits for it to connect. The moment right after an idle session wakes is one such case. Yusuf can ask for the bug list straight away, and the call itself brings the server up.